**Dreams, fast mode, session outcomes and webhook notifications on Bedrock**

Dreams, fast mode, session outcomes and webhook notifications are four Claude Managed Agents features that you can't use on Amazon Bedrock, where the service is in beta and AWS operates and bills it. They are not the only gaps: credential vaults, dynamic workflows and GitHub repository resources are absent too. AWS's page Claude Managed Agents preview availability and limitations says more about where the Amazon Bedrock API differs from the Anthropic-hosted service and what to use instead.